**Outcome, token and per-call fields in `sweep.jsonl` and `baseline.jsonl`**

`sweep.jsonl` and `baseline.jsonl`, the Claude Cookbooks latency optimization result files, give every task attempt the fields `correct` and `secs`, along with four token counts priced in `PRICE`:

```
input_tokens, cache_write, cache_read, output_tokens
```

Four more fields have one entry per model call:

```
call_secs, call_first_token_secs, call_output_tokens, call_thinking_tokens
```

The last of these, `call_thinking_tokens`, is the part of each call's output tokens that was thinking.